A solar installer keeps a copy of each past server version's files so that it can go back quickly. Since the last upgrade, the team has removed some access for its quoting agents and moved to a new key for signing their identities. Copying the old files back looks like a five-minute job.

Those files predate both changes. In self-hosted Claude Managed Agents, the old release's files can bring back access that was removed, along with an earlier signing key. The key matters for workload authorization grants (WAG, in beta), where the server signs a short-lived token that identifies an agent and trades it for an OAuth access token. Whoever holds the signing key can sign as any agent.

The team repeats each access removal and the key change in the old release's files, and does so before starting the old release.